**claude-automation-recommender: type-check and test hooks**

The claude-automation-recommender skill in the claude-code-setup plugin scans a codebase and suggests Claude Code automations without modifying files. Its quick reference tells Claude to recommend a hook that type-checks on Edit when the project contains `tsconfig.json`. When the project has a test directory, it tells Claude to recommend a hook that runs related tests on Edit. A hook here is a command that Claude Code runs automatically in response to an event. For TypeScript, the skill describes a PostToolUse hook running `tsc --noEmit`.